Dev is the person who has to assemble the review document after an outage, and copying times and numbers out of chat messages is slow. He wants the investigating agent to leave its results in a machine-readable form.

The `incident-triage-runbook` skill in Anthropic's "Ship Your First Managed Agent" workshop (anthropics/cwc-workshops) does this under one condition: the agent must have been handed an incident id. In that case, besides writing its reply with the closing root-cause line, the agent saves a structured version of its findings as JSON at this path:

```
/workspace/findings/<INCIDENT_ID>.json
```

The incident's id replaces `<INCIDENT_ID>`; the runbook's template uses `INC-0000` as its placeholder id. The stated purpose of the file is that the postmortem can be built from it. It carries the service, root cause, timeline, evidence, impact and fix, among other fields.